# Making the Cowork home screen look like the company's own

Before rolling Claude out to franchise staff, Amara, who owns her bakery chain's Team plan, wants the first screen people see to carry the company's identity, so that it feels like a workplace tool and not a personal app. Her members see Chat and Cowork as separate options. So far her workaround has been a welcome email with a screenshot and the words "yes, this is ours."

Company branding covers this. On Team and Enterprise plans, owners can add company branding to the Cowork home screen. The control is in **Organization settings**, and it belongs to owners, so Amara can make the change herself by opening **Organization settings** and adding the branding there.